`linked_organization_billing_unavailable` is an HTTP 402 error code of the Claude Messages API (`POST /v1/messages`), returned as the value of `error.details.error_code`. It means that Anthropic cannot currently bill the organization linked to the request's user profile. A user profile is the party that a request is attributed to through the `anthropic-user-profile-id` header. The cause lies with the linked organization's own account, and the response does not say what that cause is.